For a greeting-card verse generator, the developer sends Claude Sonnet 5.6 only the customer's request, with no system prompt at all. One reply includes a remark about how fast the model writes. She searches her code for the origin, finds nothing, and looks for a switch to stop it.

The origin is the API itself. It adds a short note to the system prompt that tells Claude Sonnet 5.6 its approximate writing speed. The model gets this note even when the request has no system prompt, and no request parameter turns it off. Claude Sonnet 5.6 might mention its speed or repeat the note, which explains the remark.

On cost, the note's text isn't billed. It does take up room, however: it counts toward the context window and toward any task budget that applies.